`vault_ids` is an optional array on the CreateSession request in Claude Managed Agents (beta). It lists vault IDs, which look like `vlt_abc123`, and supplies the credentials in those vaults to the session. The credentials cover two uses: authentication for MCP servers and environment variables.

```json
{
  "agent": "agent_abc123",
  "environment_id": "env_abc123",
  "vault_ids": ["vlt_abc123"]
}
```